The `worker-classification` skill in Anthropic's claude-for-legal employment-legal plugin ends its attorney brief, prepared for non-lawyers who have not yet consulted counsel on a classification, with questions to put to the attorney. The brief suggests three: whether independent-contractor (IC) status is viable here, whether restructuring through an agency or vendor would remove the risk, and what contract terms are needed to support the classification.